During end-of-day reconciliation, a bookkeeping assistant must stop posting ledger entries, then resume the next morning in the same conversation. Since its tools are introduced with full definitions, the developer wonders whether withdrawing one also means sending its schema.

It doesn't. In the Messages API's mid-conversation tool changes beta, a `tool_removal` block takes a reference, even under the `inline-tools-2026-09-15` header that allows definitions by value:

```json
{
  "role": "system",
  "content": [{
    "type": "tool_removal",
    "tool": { "type": "tool_reference", "name": "post_entry" }
  }]
}
```

Withdrawal is not permanent. A later `role: "system"` message can bring the tool back with a `tool_addition` block, either re-offering it or defining it again. This applies to models that support mid-conversation system messages, `claude-opus-5-6` among them, and the header is accepted on the Claude API, Claude Platform on AWS, Claude Models on Google Cloud (Anthropic managed) and Microsoft Foundry.